before-after-examples.md, a reference file in the brand-voice-enforcement skill of Tribe AI's Brand Voice plugin for Claude Cowork, is organized by content type. Among the types that it illustrates are a cold outreach email, a follow-up email, an enterprise proposal executive summary and a LinkedIn post. Each one appears first as a generic draft and then as a rewrite with brand voice enforced, using a fictional B2B SaaS company.